An automatic control with a failing check and a Completed attestation in effect appears as Passed on the Security posture page, yet the Compliance API does not count it as passing. This mismatch can make an API-based tally show more failures and fewer passes than the page does. In the Security posture results response (`GET /v1/compliance/organizations/{organization_id}/security_posture`), such a control carries the rating `failed`, the same rating given to controls attested as Failed, whose attestation value is `control_failed`.